**We already own our retry layer and want refusal handling to live there. What's the minimal logic for the Claude API?**

It takes three steps:

1. Detect that Claude refused the request.
2. Send the request to a second model.
3. Keep the rest of the conversation on that second model.

For step two, a retry with no fallback credit token can go to any model. A retry that redeems fallback credit needs a permitted fallback model of the one you requested, such as `claude-opus-4-8` for Claude Opus 5. Set `model` to the second model's ID on your platform, and review the model-dependent fields, because the retry is validated like any request. Claude Haiku 5.5 accepts forced tool use, for instance, while Claude Sonnet 5.5 rejects it.